The comps-analysis skill (market-researcher plugin, anthropics/financial-services) identifies three comparability red flags in a peer set, the group of companies compared with one another. Different fiscal year ends are one, because they cause timing problems. Mixing pure-play companies with conglomerates is a second. The third is labeling companies with materially different business models as "comps", the short name for comparable companies.